Claude Desktop on third-party (3P) can't always tell in advance that its virtual machine for tasks won't run. On some Windows devices, the app finds out only when the virtual machine fails to start, for example because virtualization is off in the firmware or because a security policy blocks it. Tasks start on these devices in every version of Claude Desktop, and the shell commands that Claude runs in them fail.